Seven Anthropic SDKs can automate Claude's tool loop, but only three of them are named as able to execute tools for the custom tool calls of a Managed Agents session. Python, TypeScript and Go belong to both sets. C#, Java, PHP and Ruby belong to the first set alone. A Java developer, for example, has the beta tool runner available, yet Java is not among the languages given for the Managed Agents helper, which is known as the session tool runner.